After September 23, 2026, a plain `POST /v1/messages` call on the Claude API that never asked for diagnostics still came back with this in the response:

```json
"diagnostics": null
```

The `null` means the request did not opt in. Opting in takes a `diagnostics` object on the request and needs no beta header, although sending the old `cache-diagnosis-2026-04-07` header continued to work. The feature behind the field is cache diagnostics, which left beta that day.